**Q: Our MCP extension already passed review to reach Beta. Why a second proposal for Stable, and can an extension skip Beta altogether?**

Stable promises more than Beta does: behavior is fixed within a protocol revision. SEP-3392, the Model Context Protocol's Extension Lifecycle proposal created 2026-09-25, therefore asks for a second Extensions Track SEP. That review lets the Core Maintainers weigh what Beta produced, namely real usage, independent implementations and conformance, before the project makes the promise.

Beta normally has to come first. Its purpose is real usage before the project commits to a design. The evidence for Stable is easier to collect there, and if it reveals a problem, a Beta extension is cheap to change. The Core Maintainers can waive the Beta requirement.